# Comparison: hand modeling, design-space-explore and the stages after it

The design-space-explore skill belongs to the Claude for Manufacturing plugin in the anthropics/claude-plugins-official GitHub repository. It applies changed parameters to an engineer's existing model in Autodesk Fusion and yields a batch of CAD variants. Its role can be compared both with manual work and with the stages that follow it.

**Against modeling by hand**

| | By hand | With design-space-explore |
|---|---|---|
| Pace | One design at a time | Many variants at once |
| What is covered | Three to five options, by the skill's account | A batch of variants of the existing model |
| Result | The best of a small set | New, clearly named documents and a manifest |

The skill works in the CAD tool the engineer already has open. It never designs from scratch, and the base model is never overwritten.

**Against the later stages**

| Stage | Who does it | What comes out |
|---|---|---|
| Generation | design-space-explore | CAD variants and a manifest describing them |
| Evaluation | An analysis tool or a person | Results for each variant |
| Use of the results | The `trade-study-report` skill | Consumes the returned results |

Analysis is outside the skill's job. What it does capture for every variant is the parameter values along with mass, volume, bounding box and any other property computed by the model. The manifest is produced in the shape that `trade-study-report` consumes.